**Which statement controls transcript uploads to an EFS bucket, and what does it guarantee?**

That is `TranscriptsWritesNamingTheKey`, in the transcripts role's policy for an Enterprise Frontier Safeguards (EFS) customer-held S3 bucket:

```yaml
- Sid: TranscriptsWritesNamingTheKey
  Effect: Allow
  Action: s3:PutObject
  Resource: {"Fn::Sub": "${RetentionBucket.Arn}/transcripts/*"}
  Condition:
    StringEquals:
      aws:SourceIdentity: anthropic-efs-transcripts
      s3:x-amz-server-side-encryption: aws:kms
      s3:x-amz-server-side-encryption-aws-kms-key-id: {"Fn::GetAtt": [RetentionKey, Arn]}
    "Null":
      s3:if-none-match: "false"
```

All four conditions must be met. The session's source identity (the label that names its job) is `anthropic-efs-transcripts`, the request asks for `aws:kms` encryption, it names the stack's KMS key (`RetentionKey`) by full ARN, and it carries `If-None-Match`. Two guarantees follow: each transcript is encrypted under that key, and S3 rejects a write to an object name already in use.